Yusuf wrote the script that brings up a fresh machine whenever a Claude Code cloud session is queued at his consultancy. His only monitoring is a cron job that counts error lines in a log, and it misses bursts.

In a Claude Code self-hosted environment, a public beta on Team and Enterprise plans, that script is the orchestrator's `spawn-runner` hook. The orchestrator is the optional process that starts runners as sessions queue, and it records each hook outcome as `ok`, `retryable`, or `non_retryable`. The sample Prometheus alert `ClaudeOrchestratorSpawnHookFailing` counts every outcome other than `ok`. It warns on more than 3 failures in 5 minutes per pod, once that has held for 5 minutes.

```yaml
- alert: ClaudeOrchestratorSpawnHookFailing
  expr: sum by (pod) (increase(claude_code_self_hosted_orchestrator_spawn_hooks_total{result!="ok"}[5m])) > 3
  for: 5m
  labels: {severity: warning}
  annotations:
    summary: "Orchestrator {{ $labels.pod }}: >3 spawn-runner hook failures in 5m"
```

Yusuf should tune the threshold for his fleet size.